The final quiz of AI Fluency for pK–12 Educators, a Claude Academy course, has a passing score of 80%. Any result at 80% or above counts as a pass, so a learner does not need a perfect score. Passing the 8-question quiz is what causes the course's completion badge to be added to the learner's account.